Searching past meetings by topic, client or speaker is one of the requests that users can put to Claude through a meeting connector, according to that connector's marketplace listing. The same listing says that users can also have Claude draft follow-ups, pull out the decisions and action items from calls, and retrieve meeting minutes. These uses are described for the tl;dv connector, which reads what the tl;dv meeting recorder has already captured.